# Skills for Claude and the anthropics/skills Repository

A skill is a folder of instructions, scripts and resources that Claude loads dynamically to improve its performance on a specialized task. Skills exist to make work repeatable: each one teaches Claude how to complete a specific task. Typical uses include creating documents that follow a company's brand guidelines, analyzing data with an organization's specific workflows, and automating personal tasks.

Anthropic's implementation of skills for Claude is kept in the GitHub repository anthropics/skills. The repository is distinct from the Agent Skills standard, and its README sends readers who want information about that standard to agentskills.io.

The skills collected in anthropics/skills demonstrate what is possible with Claude's skills system. They cover three broad kinds of work:

- **Creative applications**, such as art, music and design.
- **Technical tasks**, such as testing web apps and MCP server generation.
- **Enterprise workflows**, such as communications and branding.

Every skill is self-contained. It occupies its own folder, and inside that folder a file named `SKILL.md` holds the instructions and metadata that Claude uses.

Three directories organize the repository. `./skills` holds the skill examples, which fall under Creative & Design, Development & Technical, Enterprise & Communication, and Document Skills. `./spec` holds the Agent Skills specification. `./template` holds a skill template.